FTC Press Releases is an RSS feed at `https://www.ftc.gov/feeds/press-release.xml` that needs no authentication. It covers enforcement, rules, blog posts and settlements. The FTC also splits its releases into topic sub-feeds, `ftc.gov/feeds/press-release-consumer-protection.xml` and `press-release-competition.xml`, and runs a blog feed at `ftc.gov/feeds/business-blog.xml`. These addresses are listed in the Regulatory Source Catalog, verified as of May 2026, that the reg-feed-watcher skill of Anthropic's regulatory-legal plugin draws on.